Learning who on a team is stuck, what is blocking them and how long it has lasted is a job Claude does by combining the channel discussion with a connected ticket or project tracker. A question about a doc or policy is handled through a connected document store instead: the answer rests on the current version and includes a quote of the relevant section plus a link. Both abilities come with Claude Tag once an admin connects the matching tool to the channel.